**When uploading Claude Tag skills one by one falls short**

An admin can give Claude Tag a skill, meaning instructions for a tool or process, by uploading it individually in the console with no repository involved. Some organizations want more than that: a version history and code review for each edit, reuse of one skill across several bundles with no repeat upload, and a place where Claude itself can suggest improvements. Those needs point to keeping the skills in a git repository, known as the skills repository.